**Q: No `summary_prompt` set. What does the compaction summary look like?**

`summary_prompt` is an optional field of `compaction_control`, the setting for SDK-based compaction (replacing history with a summary) on the beta `client.beta.messages.tool_runner` in the Anthropic Python SDK, version 0.74.1 or later. The Claude Cookbook tutorial "Automatic context compaction" of November 24, 2025 left it out:

```python
compaction_control={
    "enabled": True,
    "context_token_threshold": 5000,
}
```

The summaries produced in that support-ticket run were organized under headings: a task overview, the tickets completed, the ticket currently in progress, next steps, key knowledge base information learned, and remaining work. That layout is what one run produced. To supply your own instructions for generating summaries, pass a custom `summary_prompt`.

Server-side compaction is the recommended route for Opus 4.6.